Nadia is writing a command-line commit-message assistant in TypeScript, and she wants the suggestion to appear in the terminal as Claude produces it. Her first version collects the whole reply into a string and prints it at the end, so the user stares at an empty prompt.

With the Anthropic TypeScript SDK, she can stream the response from the Claude API and pass each text delta (a small piece of new text) to `process.stdout.write()`, which is the recommended call for immediate display.

```typescript
const stream = client.messages.stream({
  model: "claude-opus-5-6",
  max_tokens: 64000,
  messages: [{ role: "user", content: "Write a commit message for this diff" }],
});

for await (const event of stream) {
  if (
    event.type === "content_block_delta" &&
    event.delta.type === "text_delta"
  ) {
    process.stdout.write(event.delta.text);
  }
}
```

Each `content_block_delta` event carrying a `text_delta` is written out when it arrives, and the message grows on screen piece by piece.